**Does a person have to be an owner of our Claude Platform organization to manage user profiles, or can a regular engineer do it?**

Ownership isn't required. User profiles are the per-end-customer records you create with `POST /v1/user_profiles`. When the credential that creates or manages them belongs to a person, that person needs one of four roles in the organization: developer, admin, owner, or primary owner. An engineer with the developer role in the organization qualifies.

The credential is an access token for that organization with the `workspace:developer` scope, and an Admin API key isn't needed. These role rules cover creating and managing user profiles. Sending an existing ID on a request works with any credential from the organization that can call the Messages API.